A drop in time to first token from 11.5s to 2.4s (-79%), together with a 90% cost reduction, was one result Anthropic published when it announced caching of reusable context between Claude API calls. The scenario behind those numbers was chatting with a book held in a cached prompt of 100,000 tokens, and the feature that produced them was prompt caching.